**Claude's system prompt**

The system prompt is a set of standing instructions that comes built into Claude. Anthropic writes it, not the person chatting. It forms part of Claude's context, the material Claude reads when it responds, and it is therefore present in every chat. Each time a user sends a message, the system prompt is sent along with it. Anthropic makes the text available to read, so a user can see which standing instructions Claude already has before adding any of their own.